A help-desk technician named Yusuf is looking at a designer's laptop, where Claude Code shows an error that the suggested fix didn't clear. He wants to inspect the installation first without altering anything, and only afterwards decide on repairs.

Claude Code offers two similarly named tools. From the shell, this command gives a read-only diagnostic of the installation:

```text
claude doctor
```

That matches Yusuf's first step, since it reports without making changes. The second tool is the `/doctor` checkup, which runs inside Claude Code and both finds and fixes setup problems. Yusuf runs `claude doctor` in the terminal, reads the findings, and then starts Claude Code and enters `/doctor` when he is ready to have the setup problems fixed.